Links that point away from a project got two new rules in Claude Code 2.1.354. On Windows, trusting the folder is what lets project agents, commands and `.mcp.json` files load when they link to a network share. Separately, attaching certain symlinks whose target is outside the project now requires a `Read` allow rule for the target file, because @-mentions omit those symlinks.